A bike shop owner asks what happens if Canva keeps refusing requests partway through a batch of posts. According to the worked example for the social-content-engine skill in Anthropic's small-business plugin, a second rate-limit error in one session stops the run. The first error gets a silent 60-second wait and a retry. The sample run for Okonkwo Mechanical never hits a second one, but the example shows what Claude would have sent: a report of what is generated and what remains, followed by three choices.

```
Canva is rate-limiting us. Where things stand:
  Generated:  posts 1-4 (12 designs)
  Remaining:  posts 5-6 (6 designs not yet generated)

  1. Drop to one candidate each for the last two — finishes now
  2. Pause and resume in an hour when quota refills
  3. Stop here and move to captions with what we have
```

A candidate is one design option for a post.